**Q: How far along are pharma and medtech companies with AI, really? Everyone says it's central, but I want numbers.**

The foreword of Anthropic's Claude Science product guide cites Deloitte's 2026 Life Sciences Outlook on this point. Deloitte surveyed 280 biopharma and medtech leaders, and 78% of them expected AI to play a central role in driving major change that year. Implementation trailed expectation by a wide margin: only 14% reported that AI tools were fully implemented into daily workflows, and another 40% said they were still working toward that. The figures are Deloitte's survey results as reported in Anthropic's guide, and they describe what those 280 leaders expected and reported.